**Subagent hooks and agent fields in Claude Code**

Hook authors working with subagents in Claude Code gained features over two consecutive releases. In 2.0.42, hooks for `SubagentStop` received two fields, `agent_id` and `agent_transcript_path`. In 2.0.43 a new event joined it, `SubagentStart`. To have skills load automatically for a subagent, 2.0.43 offered a skills field in frontmatter, and custom agents got a field named `permissionMode`. That release also put `tool_use_id` on two types, `PreToolUseHookInput` and `PostToolUseHookInput`.